**Connector tools that need a person**

*One of my connectors has a tool that's flagged as requiring a human. If my nightly Claude task is supposed to use it, will the run sit there until I wake up?*

No. When a connector marks a tool as needing a person, Claude scheduled tasks go on without that tool, so the run continues and the tool isn't used. Plan the task so that its result doesn't depend on it. This differs from a tool that you've set to **Always ask** or that your organization requires approval for. In those cases, a scheduled task may either wait for your answer or finish without the tool. Check the connector tools a task needs before you schedule it.